Renaming every model string at once looks risky to Piet, who maintains a port-logistics dashboard. Some files send requests, one defines the model choices, and others merely hold the name as text. One service also runs on Amazon Bedrock.

`/claude-api migrate`, a subcommand of the `claude-api` skill bundled with Claude Code, sorts this out before it edits. Each file is classified as a caller, a model definer, or an opaque string reference. The skill then swaps model IDs across all supported languages, typed SDK constants included:

```text
Model.CLAUDE_OPUS_4_8 → Model.CLAUDE_OPUS_5_5
```

Cloud platform detection protects the Bedrock service. Platform-specific ID formats are preserved, so the `anthropic.` prefix on Amazon Bedrock IDs stays in place. The skill also skips changes for features that are unavailable on partner-operated platforms.